**Our computer use agent runs on Claude Opus 4.5. Somebody said it's retired like Claude Sonnet 4.5. True?**

Not quite: the two models have different statuses. On Anthropic-operated platforms, Claude Opus 4.5, which uses the beta `computer_20251124` tool version, is deprecated. Claude Sonnet 4.5 is retired there, along with Claude Sonnet 4, Claude Opus 4.1, and Claude Opus 4; those four are listed for the beta `computer_20250124` version.

These statuses describe Anthropic-operated platforms only. A partner-operated platform sets its own retirement schedule. For the actual retirement dates and the recommended replacement for each model, look at the deprecation history on the Model deprecations page.